# Briefing: confirmations and side effects in the tres-cost-basis skill

The tres-cost-basis skill belongs to the TRES Finance plugin for Claude Code and manages cost basis for crypto assets. Three of its GraphQL mutations carry an instruction that Claude always confirm with the user before executing, and each reaches further than a single record.

**`bulkFiatEdit`.** This mutation overrides fiat unit prices for one asset over a range of dates, for example to correct OTC prices or to resolve MISSING_FIAT issues, where a sub-transaction lacks a fiat price. Its parameters need confirmation because potentially many sub-transactions receive fiat values. When the price comes from a historical lookup, Claude is told to apply the looked-up unit price with `startDate` and `endDate` both set to the transaction's day, which avoids overwriting the prices of other transactions.

**`createReevaluation`.** A reevaluation is an adjustment to the fair market value of inventory lots. Creating one also adds a manual transaction to the ledger to represent that adjustment, and Claude must tell the user so. The link holds in reverse: `deleteReevaluation(reevaluationId)` removes the manual transaction along with the reevaluation.

**`setSpecIdRules`.** Spec-ID rules name the acquisition lots that a disposal uses. The mutation takes a `subTransactionId` and a list of `SpecIdRuleInput` rules, and whatever rules already exist for that outflow sub-transaction are all replaced.

**Shared follow-up.** After bulk fiat edits, after creating a reevaluation and after setting spec-ID rules, the skill has Claude suggest that a cost basis recalculation be triggered.